Anthropic Human Review and Access Transparency move in opposite directions when you save Enterprise Frontier Safeguards (EFS, beta) for a Claude Platform on AWS workspace. Human Review turns off and is always off with EFS. Once that takes effect, the small, specialized team at Anthropic no longer reviews the workspace's new prompts and responses, and reviewing Safety Cases becomes your team's job. Access Transparency, which records Anthropic personnel access to covered data, turns on unless it's already on, and you can't turn it off.